**After a certificate renewal for the egress gateway, restarting `cma-egress` alone should do it, right? (Self-hosted Claude Managed Agents on Kubernetes.)**

No, the servers need a restart as well. Renewal creates a new certificate authority and a new gateway key and stores them in both the `cma` and `cma-server` namespaces. The procedure ends with two commands:

```bash
kubectl -n cma-server rollout restart deployment -l anthropic.com/role=server
kubectl -n cma rollout restart deployment/cma-egress
```

The first selects the server deployments in `cma-server` by the label `anthropic.com/role=server`. The second restarts the gateway, the proxy that your sandboxes use to reach the internet, in the `cma` namespace. Carry out the renewal while no session runs.